**I created a domain rule on a Claude Tag Bundle and the response has two IDs that look pretty different. Which one is which?**

The prefixes tell them apart. In the response from the Claude API's beta Create Bundle Domain endpoint, `id` belongs to the new Bundle Domain, the allow or block rule you just made, and it starts with `apr_`. The `bundle_id` field identifies the Bundle that the rule belongs to, and it starts with `capp_`:

```json
{
  "id": "apr_01SvpyRQK3nN6eH9uhRA7n1q",
  "bundle_id": "capp_011CZkZjLP1cWxj5EtMmdgbq"
}
```

The `capp_` value is the kind of identifier that goes in the request path, `/v1/organizations/claude_tag/bundles/{bundle_id}/domains`. An `apr_` value names one rule, not a Bundle.